Telemetry destinations in the Claude API are OpenTelemetry destinations that an organization registers, each covering some or all of its workspaces. Coverage is not exclusive: several destinations can cover the same workspace. Every one of those destinations receives the workspace's spans, on the condition that the destination is enabled. The state that matters is each destination's own, so one overlapping destination can be enabled and receiving spans while another is disabled.